# Recipe: logging why a Claude Code run is waiting

A long `claude -p` job that seems idle may be retrying API requests. Claude Code reports retries in `stream-json` output as `system/api_retry` events, and this jq filter prints the fields that explain the delay:

```bash
claude -p "Summarize this project" --output-format stream-json --verbose --include-partial-messages | \
  jq -c 'select(.type == "system" and .subtype == "api_retry") | {attempt, error, no_response, usage_limit}'
```

**Read `error` first.** It is a category string drawn from a fixed list: `rate_limit`, `overloaded`, `server_error`, `authentication_failed`, `oauth_org_not_allowed`, `cloud_credential_error`, `account_on_hold`, `billing_error`, `invalid_request`, `model_not_found`, `max_output_tokens` or `unknown`.

**Then check the two optional objects.** Each is present only under a specific condition, and the filter above prints `null` for one that is absent.

- `no_response` is included when the failed attempt received no response headers in time. Inside it, `waited_ms` is the time that attempt spent waiting and `retry_wait_ms` is the time the retry will wait. Claude Code v2.1.261 or later is required.
- `usage_limit` is included while the retry is holding for a usage limit to reset, and only with `CLAUDE_CODE_RETRY_WATCHDOG` set. Its `resets_at` value is a Unix timestamp in seconds. The optional `rate_limit_type` says which limit applies, such as `seven_day`. Claude Code v2.1.348 or later is required.

On versions older than those minimums, an empty value in the log says nothing about whether headers were late or a usage limit was reached.